Framing-progression is an opt-in-only transition style in the UGC video pipeline of the QuickDesign skill, which produces multi-segment talking-avatar videos with the QuickDesign CLI. Every segment uses the same source image, and the middle segment gets an explicit "Medium close-up framing" line. The style is for users who want a zoom-in/out feel without any image edits.